# Runbook: sign-ins, certificates and credentials around Claude Code

This runbook lists four places where credentials lapse or fall short, with the signal that Claude Code gives for each since the October 2026 releases.

## Claude apps gateway (administrators)

The gateway presents a certificate to the identity provider. Claude Code 2.1.290 (October 5, 2026) made the gateway log a warning during the last 30 days before that certificate expires, so watch the log for it and plan the replacement within that period. The same release improved the warning logged when an upstream's cloud credentials or connection fail. Read to the end of the warning, because it now closes with the underlying cause.

## Cloud sessions (developers)

Starting a cloud session without a claude.ai sign-in produces an error. As of 2.1.290 the message points to `claude auth login` and /login. The earlier wording blamed API-key authentication, and that wording was removed. Sign in with either command.

## MCP servers (developers)

An MCP (Model Context Protocol) server may ask for more OAuth scope during a tool call. Version 2.1.288 (October 2, 2026) added a re-authenticate prompt for that moment. A server may also show a URL prompt, which sends you to a page. If the server cannot report when you are finished, 2.1.288 made the tool call wait until you choose "I'm done, continue", so complete the browser steps first.

## Remote Control

When the server credential behind Remote Control expires, 2.1.288 kept sessions connected during renewal. If renewal gives up after a server outage, the sessions are kept.